**Preparing a WebSocket address for Claude Code**

Before handing Claude the address of a WebSocket feed, check that it starts with `ws://` or `wss://`, that every character is ASCII, and that it holds neither whitespace nor embedded credentials. Giving Claude an address in that form is how you begin a background watch of the feed in Claude Code. The watch runs through the Monitor tool, which reports messages as they arrive.